A bug-triage prompt describes eight defects, and the JSON array from the Claude API holds just the first. On models such as `claude-opus-5-6`, structured outputs can behave this way if every item ends with lengthy free text like `description`. Put `description` in `required`, let it be `null` where a defect might have none, and place something brief and required, such as `severity`, behind it so that the long text no longer comes last.